`display` is a field within the thinking configuration of a Claude API request. It governs the thinking phase, the period in which a model reasons before it writes its answer, and determines what the stream carries in that period. The field matters for perceived latency because turning on streaming does not guarantee immediate output: when the model thinks first, the response can open with seconds in which nothing is visible. Its values and defaults depend on the model.